**Q: Our router keeps a cache keyed on each conversation's prefix. Is there any signal from Claude Code that an entry is dead and can be evicted?**

Watch for `x-claude-code-context-compacted`, a gateway hint header in Claude Code v2.1.273 or later. It appears once, on the first main-conversation request after a compaction, which is the step that summarizes the conversation. From that request on, the earlier conversation prefix is no longer used, so a cache keyed on it can be dropped. The values match those of `x-claude-code-compaction`: `auto`, `manual`, or `reactive`. Act on it when it arrives, since later requests don't repeat it. With a custom base URL, set `CLAUDE_CODE_GATEWAY_HINT_HEADERS=1` to receive hint headers.